A stream handler that builds text only from `content_block_delta` events will miss an on-demand compaction summary, because that beta Claude API response contains no deltas. The handler should also tolerate `ping` events, which can come before or between the block's events. The whole `compaction` block is found in one `content_block_start` event, which is then closed by `content_block_stop`.